**Help me pitch the upgrade from `claude-opus-5-5`**

*My manager asked where we go next and whether the move takes anything away from us. What do I tell her?*

Tell her the destination is Claude Opus 5.6. It is the current Opus model and the suggested migration target for Claude Opus 5.5, which is now legacy.

On the headline numbers you lose nothing. Both models cost $4 per million input tokens (MTok) and $20 per million output tokens, both have a 1M-token context window, and both have a 128K max output. The gain you can point to is fresher knowledge. Claude Opus 5.6 has a reliable knowledge cutoff of October 2026, versus June 2026 for Claude Opus 5.5. That cutoff is the date through which a model's knowledge is most extensive and reliable.